Answers in a yoga-studio booking assistant appear word by word as Claude writes them. The developer, who uses Claude on Amazon Bedrock (`bedrock-runtime`), worries that tying each call to a particular studio means giving up streaming or migrating to the other Bedrock offering.

No such change is needed. User profiles, whose IDs attribute requests to end customers, work on both offerings: Claude in Amazon Bedrock (`bedrock-mantle`) and Claude on Amazon Bedrock (`bedrock-runtime`). On `bedrock-runtime`, three request types can carry the ID, streamed or not: the Messages API, `InvokeModel` and `Converse`.

The ID is sent in the request body as `user_profile_id`. `InvokeModel` takes it at the top level, and `Converse` takes it inside `additionalModelRequestFields`. Claude Opus 4.1 requests and batch inference jobs should leave it out.